The default design system in Claude Design is preselected whenever someone starts a new design. An Owner or Primary Owner sets it, and after that, team members don't each need to upload brand assets. They can simply begin creating. An organization isn't limited to one: it can keep multiple design systems, for example for different brands or sub-teams.